A veto over any step in retiring a Model Context Protocol feature rests with MCP's Lead Maintainers. The steps they can block are those the Core Maintainers decide through the governance decision process: accepting a deprecation SEP, removing a feature while a release is prepared, extending or reversing a deprecation by SEP, and shortening the window through expedited removal. This division of authority appears in SEP-2596, created 2026-04-17.